Lena, a freelance developer, has just uploaded a client's product manual to the Claude API. Before writing more code, she wants a quick check from her terminal that the file is there.

One curl command against the Claude API's List Files endpoint does it. The request is a `GET` to `https://api.anthropic.com/v1/files`, with a version header and her API key sent as a bearer token:

```bash
curl https://api.anthropic.com/v1/files \
    -H 'anthropic-version: 2026-10-21' \
    -H "Authorization: Bearer $ANTHROPIC_API_KEY"
```

The key comes from the `ANTHROPIC_API_KEY` environment variable. A 200 response contains a `data` array of file metadata, where Lena can look for the manual's original name in `filename`. A page holds 20 items by default, so she may need to follow `next_page`. This command targets the Claude API directly; Claude Platform on AWS, Google Cloud (Anthropic managed) and Microsoft Foundry use different URLs and credentials.